A position seen in a full-viewport screenshot can be named in the Claude Messages API browser toolset with the same pixel frame, since both use viewport pixels. The horizontal distance from the viewport's left edge becomes `x`, and the vertical distance from its top edge becomes `y`; neither may fall below 0. With `type` set to "coordinate", the resulting object is a `BrowserCoordinateTarget`.

```json
{ "type": "coordinate", "x": 0, "y": 25 }
```